Write access in Anthropic's `market-researcher` managed-agent template is kept apart from untrusted input. The worker that holds `Write`, along with `Read` and `Edit`, never touches third-party reports or issuer materials and has no connectors. In the template's three-tier isolation table, published in the anthropics/financial-services repository on GitHub, this worker is labelled the Write-holder, and its name is `note-writer`.